**Matching project activity to groups from the spend-limits API**

Group identifiers of the form `rbac_group_...` are written identically in the spend-limits API and in project analytics, so a Claude Enterprise organization can line the two up. To get such an identifier on project rows, a caller with a `read:analytics` key sends `group_by[]=rbac_group_id` to the beta Claude API endpoint Get Project Usage (`GET /v1/organizations/analytics/projects`). The grouped rows then carry the tagged RBAC (role-based access control) group ID in a field called `rbac_group_id`. Requests that do not group on that dimension get rows without it.